**A user pasted an API token into Claude Code. Will it be in my export?**

Yes, expect it to be there in plain text. The Claude Compliance API, available to Claude Enterprise organizations, does no masking on transcripts of local sessions, meaning sessions that run on users' machines. `GET /v1/compliance/apps/sessions/local/{session_id}/messages` returns user prompts, assistant text, tool calls, and the text portions of tool results as they were sent. Size truncation is the only change applied to that content.

Pasted tokens are just one route. A credential can also sit in a tool call's input or in the text that a tool returned, and URLs and personal data come through the same way. Handle everything that you retrieve from this endpoint as sensitive.